Not every limitation of Azure hosting on Microsoft Foundry shows up as a failed request. Consider an application whose tool sends back a picture for Claude to look at. When that tool is an MCP tool and the Claude deployment is hosted on Azure, the picture is swapped for text and nothing reports an error. Error handling therefore won't reveal this replacement of images from MCP tools.